A computer use integration built for Claude Haiku 4.5 fails with a 400 error on Claude Haiku 5.5 as long as its request declares `computer_20250124`. The repair has three parts. The `computer-use-2025-01-24` beta header is dropped. The old entry in `tools` is replaced with `{"type": "computer_toolset_20260801"}`. The request and agent loop then receive the further changes described for migrating from `computer_20251124`. After that, Claude Haiku 5.5 performs computer use through the `computer_toolset_20260801` toolset.